**Q: We know how subagent threads behave with async tools. Can I treat a workflow run's thread the same way when something stops it?**

Only partly. In Claude Managed Agents (beta, header `managed-agents-2026-04-01`), the thread of a workflow run follows the async tools rules for a subagent's thread, and then adds rules of its own.

The one that matters for stops is this: a stop other than the session budget fails the run's thread. The server ends the thread's scripts and closes its open calls. Calls that wait on you are closed too, so a pending answer or approval doesn't keep them alive. The budget is the exception, since this failure rule covers only the other kinds of stop.